**Questions and answers: making a Claude support chatbot more accurate**

*How can I tell whether my support prompt is ready for customers?*
Measure it. Prompting often takes testing and optimization to reach production quality. Evaluate the chatbot's performance through a systematic process that pairs quantitative methods with qualitative ones. A strong empirical evaluation, built from the success criteria you have defined, is what allows you to optimize the prompts.

*Does Retrieval Augmented Generation help with accuracy, or only with speed?*
It helps with both, under one condition. RAG retrieves information relevant to the current query in place of putting all context into each prompt. In support systems that have extensive context requirements, it has been shown to deliver three benefits: higher accuracy, faster responses and lower API costs.

*Will RAG answer a question about a customer's balance?*
Embedding-based RAG, which stores information as vectors, is insufficient when the query needs real-time information such as account balances or policy details. Tool use, where Claude asks the application to call an external tool or API, is the better choice for accurate, current answers.

*What reduces hallucinated answers?*
Add fact-checking mechanisms and citations so that replies are grounded in the information provided to Claude.

*Is anything else worth checking once replies are grounded?*
Cross-check the agent's output as well. For an insurance assistant, that means verifying that what it tells a customer lines up with the insurer's own policies and with known facts.